If Claude Desktop restarts on its own after sitting idle for 2 minutes, a likely cause in a 3P deployment is a configuration change that needed a relaunch. Users get 24 hours, unless an administrator has set another window, to relaunch themselves, and then the restart becomes required. Unfinished work can postpone it by as much as six more hours on Claude Desktop 20.12914.0 or later. This is how the app enforces settings saved in Anthropic's Enterprise Admin Console that can't apply while it runs.